The admin screen in front of a car dealership group's developer doesn't match a colleague's runbook, and a suspected break-in leaves little time to guess. For a compromised Claude Enterprise MCP tunnel, what the tunnel's page shows picks the path.

A **Beta** badge, a **Beta token**, or a missing **Connect tokens** section means the response for a research preview tunnel comes first. It is skipped if those steps are what led to the compromise response.

An organization that doesn't have access to MCP tunnels sees a **Tunnel token** in place of a banner or a **Beta token**. What the page allows for that token decides the steps:

- If its value can be shown, follow the steps for "This is a beta tunnel."
- If it can only be rotated, follow the steps for a **Beta token**.